Leftover files from an earlier job keep turning up in later ones, and the infrastructure lead at a game studio traces the cause to one long-lived container handling several Claude Code sessions. The studio uses Claude Code self-hosted environments (public beta, Team and Enterprise plans), where runners are processes on the organization's own infrastructure that execute cloud sessions.

The fix is ephemeral, per-session containers. He runs each runner process in a fresh container or VM that is destroyed when the process exits, and sets these runner flags:

```
--capacity 1 --drain-grace-sec 0
```

The value `0` is already the default for `--drain-grace-sec`. With both settings, each container serves exactly one session. If he raises the capacity, or sets a positive drain grace, a single container serves multiple sessions from the same locked owner.